Plugins for a note-taking app each ship a small `.json` file describing the record they store: one for book highlights, one for meeting action items, one for bird sightings. The app's developer wants Claude to turn a free-text note into the right record. No class in her code describes these shapes, because third parties write them.

Structured outputs on the Claude API make Claude's response follow a JSON schema sent with the request, and that schema can be plain JSON. The raw form is intended for this case: a schema read from a file, lifted from an OpenAPI spec, or built by code at runtime, as opposed to one derived from a type in your programming language.

She loads the plugin's file, sets `additionalProperties` to `false` on every object, removes unsupported features and non-JSON-Schema keywords, and passes the result as `schema` inside `output_config.format`, with `"type": "json_schema"`.